**A Debugging Timeline: No Raw Frames from a Zoom Meeting**

A developer's Windows application joins a Zoom meeting and subscribes to a participant's raw video, yet `onRawDataFrameReceived()` never runs. The developer works through the checklist in the raw video capture guide from the Zoom plugin for Claude (Anthropic's knowledge-work-plugins repository), which is based on Zoom Windows Meeting SDK v6.7.2.26830. The checks are arranged here by the stage of capture they concern.

**Before capture starts.** The SDK user needs the required permissions, either as host or co-host or through granted permission.

**At the start call.** `StartRawRecording()` or `StartRawLiveStream()` has to come before the subscription, so the developer confirms that the order is not reversed.

**Just after it.** A pause of roughly 500 ms should separate the start call from the subscription.

**At subscription.** Two values matter. The user ID must be valid, meaning it is not 0 and it exists in the participant list. The data type must be the right one, `RAW_DATA_TYPE_VIDEO` for camera video.

**During the meeting.** The subscribed participant must have their video turned on.

**At delivery.** The renderer delegate, the `IZoomSDKRendererDelegate` object that receives frames, has to implement `onRawDataFrameReceived()` correctly.

Alongside the checklist, the guide offers one test for this symptom: subscribe to your own video stream first. Its stated reason is that your own stream is easier to control, so the developer tries it before returning to the other participant.